**Send file content and Largest file size (MB) work together (Inference hooks)**

**Send file content** and **Largest file size (MB)** are Owner settings for Inference hooks file checks (beta, Claude Enterprise). Before an Owner turns on **Send file content**, the AI security server must accept request bodies up to 64 MiB, and many servers default to far less. If the server can't accept that much, an Owner must lower **Largest file size (MB)** until file frames, the requests sent for uploads, stay under the server's limit. Prompt frames, which carry the conversation transcript, don't get smaller when that setting is lowered.